A gym chain lets members freeze a membership only under certain conditions. Dana, who builds the chain's member assistant, has to decide where those rules are tested and what the assistant gets back when a member doesn't qualify.

Anthropic's single-agent-loop-kit covers this in its tool spec template, `skill/templates/tool_spec.md`. Preconditions, the conditions that must hold for the tool to go ahead, are checked inside the tool. Each one is paired with the message returned when it fails:

```
| Check | Message returned |
| --- | --- |
| | |
```

The template's instruction for the wording is: "Write the message so the agent can act on it or explain it to the user". Dana adds one row for each freeze rule. She phrases every message to say which condition was not met, so that the agent can either take another step or tell the member why.